**Q: How can the Claude API tell that a thinking block I send back is one Claude really wrote?**

It relies on cryptographic signatures. A thinking block, the part of a response that carries Claude's reasoning, comes with a signature, and the API uses that signature to verify the block's authenticity.

The practical consequence shows up in tool use. When Claude's tool request arrives with a thinking block and you later post the `tool_result`, the signature has to travel back as part of that block. Returning only the reasoning text is not enough. Keep the entire block as you received it, without edits, and include it with the corresponding tool results.